**Every file that leaves Claude's code execution sandbox gets a C2PA signature, right? My TIFF had one, so the slide deck should as well.**

Only supported media formats are signed. On the Claude API, C2PA Content Credentials (a signed manifest in the file's metadata) are attached when you download a supported file through the Files API. The supported formats include:

- **Images:** PNG, JPEG, GIF, WebP, TIFF, HEIC, AVIF, SVG
- **Video:** MP4, MOV
- **Audio:** MP3, WAV, FLAC, M4A

Your TIFF is on that list and the deck is not. Office documents, PDFs, and text files aren't supported formats for signing, so they arrive without a credential even though Claude produced them in the same sandbox.